To separate the effect of a new model from the effect of an outdated prompt, Anthropic compared three setups: an older Claude model, its successor given an identical prompt, and that successor once the prompt had been audited. One clean system prompt served as the base, and six variants each gained one habit typical of prompts for Claude Opus 4.8 and Claude Sonnet 4.6. Scoring was deterministic, over 44 tickets that Anthropic wrote itself. This design belongs to the support-desk prompt-audit evaluation, whose results for Claude Opus 5 and Claude Sonnet 5 were reported August 8, 2026.